**I already have the security guidance plugin and Code Review set up. Isn't the Claude Security plugin just a rename of one of those?**

It is a separate tool. Claude Code has three tools in this area, and each does its own job:

- The **security guidance plugin** reviews code as Claude writes it.
- **Code Review** reviews pull requests.
- The **Claude Security plugin** runs a multi-agent vulnerability scan of your codebase, covering a whole repository or a set of changes, and can turn the findings you choose into patches.

If your goal is to scan an existing repository for vulnerabilities, the Claude Security plugin is the one that fits.